**Q: Ruby beginner. After streaming a reply on a Claude message thread, must I stitch the events together myself to get the complete message?**

No. In Ruby, read `stream.accumulated_message` on the stream object that `thread.stream(...)` gave you. Python and TypeScript also take the finished response from the stream rather than from the thread helper, under different names:

| SDK | Finished response |
| --- | --- |
| Python | `stream.get_final_message()` |
| TypeScript | `stream.finalMessage()` |
| Ruby | `stream.accumulated_message` |

Read the stream to its end, because the helper records the response at `message_stop`. Message threads are a beta feature of the Claude API that stores a conversation on the server so that each later turn uploads only its new messages.